The backend of a language-school platform is Ruby, except for one shell script full of curl commands that lists the organization's Claude workspaces. The developer wants that job in Ruby with the rest and needs to know which credential to supply.

On August 26, 2026, the Admin API, which manages the organization itself, became available in the `ant` CLI and in the Python, TypeScript, C#, Go, Java, PHP, and Ruby SDKs under `client.beta.organization`. The CLI and SDKs read either of two credentials from the environment:

- an Admin API key from `ANTHROPIC_API_KEY`
- an `org:admin` OAuth token from `ANTHROPIC_AUTH_TOKEN`

A later change affects the choice. From January 7, 2027, API keys could no longer perform sensitive actions, such as inviting members, in a Claude Console organization by default, and an access token was to be used instead.